`legal-clinic` is a plugin in Anthropic's Claude for Legal repository aimed at law school clinics. It provides professor setup and a student semester ramp, along with a supervisor guide for each practice area that carries a pedagogy posture of assist, guide or teach. The plugin also includes structured intake with cross-area issue spotting, deadline tracking with malpractice-aware caution, memo scaffolds, routine and plain-language client letters, and semester handoffs. According to the repository's README, it is built within ABA Formal Op. 512.